**`TLS certificate reloaded` in MCP tunnel proxy logs on Docker Compose**

`TLS certificate reloaded` is the log line to look for on Docker Compose when replacing the certificate authority (CA) of a server certificate you supplied to a Claude Enterprise MCP tunnel. It counts only if its time is later than your copy of the new files. View it with:

```bash
docker compose logs --since 1h mcp-proxy
```

A host also qualifies if you created its containers again after that copy. Every host has to meet one of these two conditions before you continue.